**What a junior bookkeeper can reach**

A controller at a landscaping company is thinking about letting her new bookkeeper, Tomás, work with the company's accounts through Claude. Her question is simple: will he be able to see or change more than he already can?

For the DualEntry plugin on the Claude marketplace, the listing answers directly: "Access is governed by your existing DualEntry role and permissions." The plugin can access and create financial records across a user's ledger, according to the listing, and what a given person can do through it follows the role and permissions that person already has in DualEntry. To know what Tomás can do from a Claude conversation, the controller looks at his existing DualEntry role and permissions.